One project is holding up a labeling effort at a bicycle rental startup. It is a classic claude.ai project, the developer's role can't view spend by project, and neither the Claude Enterprise Analytics API nor the Compliance API is turned on. She has no way to get its identifier.

Claude Platform's project tag endpoints (beta) need a project ID. For a classic project, that ID comes from the spend CSV export, the Analytics API, or List projects in the Compliance API, and all three are closed to her.

The tag can still be set without the ID. Someone who can edit the project can tag it directly in claude.ai. She asks the fleet manager, who has edit access to that project, to add the tag there, and she drops the project from her script's list.